**What to tune when adopting Claude Sonnet 5.6**

A declined request, an unmeasured bill, and instructions written for an older model are three issues that any move to Claude Sonnet 5.6 on the Messages API should address. For instructions, review your prompts. For cost, try several effort levels, settle on one, and measure what you spend; `medium` is the default. For declined requests, set up fallback to another model and cover each refusal category in your code. Such responses are marked by `stop_reason: "refusal"`.